**Q: Three of our services need the same Claude persona with the same tools. Does each service have to carry its own copy of the prompt and tool list in Claude Managed Agents?**

They can share one definition. Claude Managed Agents (beta, header `managed-agents-2026-04-01`) has a resource called an agent, which bundles the model, system prompt, tools, MCP servers and skills that shape how Claude behaves during a session. Create that agent once, keep its ID, and have each service reference the ID whenever it starts a session. The agent is also versioned: its `version` starts at 1 and increments whenever an update changes it. A single versioned persona and capability set is easier to manage across many sessions. If you run on Amazon Bedrock, expect some of this setup to work differently.